**Four cases where reasoning pays off in UI automation**

An unanticipated dialog appears and the agent has to recover. A task needs several steps planned before the first click. Information on screen has to be checked against the task instructions. A demanding project has to be finished in professional software. These are the four situations in which extra thinking benefits a computer use model most, according to Anthropic's May 2026 article "Best practices for computer and browser use with Claude," whose recommendations apply to Opus 4.6, Sonnet 4.6, Haiku 4.5 and Opus 4.7 unless noted otherwise.